Dana edited her migration plan last month, narrowing one phase and adding a precondition. Now she wants assurance that the rewrite will respect those edits and will not quietly work around them. In the Code Modernization plugin's `modernize-transform` command, "the brief is binding."

If `MODERNIZATION_BRIEF.md` exists, Claude is told to find the phase whose `Command:` is this command and whose `Modules:` include the module being rewritten. That phase's scope, entry criteria, exit criteria and any edits the user made must be followed. When an entry criterion has not been met, it becomes the next step: the instruction is to "meet it, never re-plan around it." So Dana's precondition gets satisfied before the rewrite proceeds. If no phase covers the requested module, Claude is told to stop and ask which phase this is.